# Worked example: counting sessions in one Slack channel

A support team uses Claude Tag, the second generation of the Claude app in Slack, in a channel named `#support`. This example follows one day in that channel using the idea of a session, which is the unit of work behind a single conversation.

**Morning.** Priya opens a thread with Claude about a confusing ticket. The thread binds to one persistent session. An hour later Marco replies in the same thread with a follow-up question. No second session is needed: any member of the channel continues a thread's session by replying in that thread.

**Midday.** Lena starts a new thread with Claude on an unrelated ticket. Since each thread has its own session, the channel now has two thread sessions.

**Afternoon.** Claude also works at the top level of `#support`, outside threads. A channel used this way carries one more session, belonging to the channel itself and kept apart from the session of every thread. The count is now three: Priya and Marco's thread, Lena's thread, and the channel.

**Evening.** Marco asks Claude for a daily digest. That request describes a routine, the Claude Tag term for a task that Claude runs on its own, whether scheduled or run once. A channel watch is another kind of routine.

**Where the channel's settings come from.** Settings are attached to scopes, the levels that Claude Tag configuration can target, and scopes inherit downward. `#support` gets the settings of the workspace it belongs to, plus any that were added for `#support` alone. If the workspace has one set of instructions and the channel has another, the channel gets both.